A field technician named Olga drops seven site photos into a single Slack message and asks the assistant to describe the problems in each. The reply covers only five of them.

Claude Tag, Claude working in a Slack workspace, accepts up to 5 files per message and ignores any beyond the fifth. Olga can post the remaining two photos in another reply in the same thread.

Size limits apply too, and they depend on the file type:

- Images: up to about 3.75 MB each
- PDFs: up to 5 MB each
- Other files such as spreadsheets, code, archives and documents: up to 100 MB each

Before her next upload, Olga checks that each photo is under the image limit and splits large batches into messages of five files or fewer.